Before approving a new integration, an engineering director asks a pointed question: if a junior engineer on the mobile team connects Claude to the company's chaos engineering platform, could Claude reach the database team's production systems? For the Steadybit connector, the answer depends on that engineer's own access, because the connector acts as the user. Everything Claude sees through it is scoped to the user's own permissions. That means the user's teams, the environments belonging to those teams, and the actions those teams may run. If the junior engineer's teams cannot see the database environment or run a given action in Steadybit, Claude working through the connector on that engineer's behalf cannot either.